**Q: I already have a few sample values sitting in a Python dict. Does the Claude Cookbook's test data notebook have something that formats them as examples?**

It does: `construct_example_block(variable_dict)`. In the notebook "Generate synthetic test data for your prompt template" (August 16, 2024), this Python function takes a `{variable: value}` dictionary, where each key names a placeholder in your prompt template, and returns an XML-formatted example. Passing `{'animal': 'cat', 'topic': 'movement patterns'}` gives:

```
<example>
<variables>
<animal>
cat
</animal>
<topic>
movement patterns
</topic>
</variables>
</example>
```

Each key becomes a tag and each value sits between its opening and closing tags. Every tag and value is on its own line, and the whole set is wrapped in `<variables>` and then `<example>`.